Files, skills, batches, and Claude Managed Agents resources stay behind when a team leaves its current Anthropic organization for the Anthropic-run Claude API on Google Cloud. The old API keys, workspaces, and Claude Console settings don't come along either. Workspaces have to be set up again, and access is given through IAM roles granted on the Google Cloud project, which take the place of API keys. These rules apply to any move from an existing Anthropic organization to Claude Models on Google Cloud (Anthropic managed).